**Driving parameters in a parametric CAD model**

A driving parameter, as the design-space-explore skill in Anthropic's Claude for Manufacturing plugin uses the term, is a dimension that other geometry in a parametric CAD model depends on. Parametric models are built from such dimensions. The skill's illustration is `wall_thickness`: when its value goes from 3mm to 4mm, each feature defined relative to it regenerates automatically. Fillets, ribs and mounting bosses are the dependent features it names.